**One of our team members asked for a higher spend limit in the Claude API and it went through without anyone clicking approve. Does that bump stick around forever?**

It does not, unless someone changes it. When a member's spend-limit increase request is approved automatically, the Claude API's beta Spend Limits API records this as a `BetaSpendLimitAutoRaise` object, an automatic raise on that member's per-user limit. The raise has an `expires_at` time. Some time after `expires_at`, Anthropic reverts the limit. The revert is not guaranteed to happen at that exact moment.

There is one exception: if the limit is set to a different amount before the revert takes place, Anthropic does not revert it.